Python-only support marks the legacy code execution version on the Claude API, `code_execution_20250522`. Each later version of this server tool brings something specific. Bash and file operations come with `code_execution_20250825`. Programmatic tool calling from within the sandbox comes with `code_execution_20260120`. A tool description that states the per-cell time limit comes with `code_execution_20260521`. Those last two additions are capability-keyed, which means older and newer versions are both current and you choose by need.